"Your receipt from Anthropic" is the subject line to search for when looking for past Claude Team plan invoices by email. After each charge on a Team plan purchased directly on the web, Anthropic automatically emails the invoice to the organization's billing email address or addresses, so the search should be run in that inbox. To change the billing email address or add more recipients, contact Anthropic's Support team.